A developer of a sales-call summarizer wants to load her real working notes into a local test, reasoning that the practice login runs only on her own computer. She is using the mock sign-in provider that comes with the self-hosted Claude Managed Agents release to try the console, which needs single sign-on.

She should use disposable sample notes instead. The mock provider gives an administrator's token to anyone who reaches it, which is why it is meant for throwaway data only. "Anyone" extends further than her browser. On Docker Desktop it covers the sandbox containers, where the agent's tools run. Under some Docker Engine releases before 28.3.3, it also covers other machines on her network.

The warning applies when the Compose stack is started with `COMPOSE_FILE=docker-compose.yml:docker-compose.oidc.yml`, the setting that adds the mock provider.